**Q: I merged a title row in Office JS, set its text, and got `InvalidArgument`. Does Anthropic's comps skill cover this?**

A: The comps-analysis skill in anthropics/financial-services warns about this pitfall. Calling `.merge()` and then setting `.values` on the merged range throws `InvalidArgument`, because the range still reports its pre-merge dimensions. The fix it gives is to write the value to the top-left cell alone, then merge and format the full range:

```js
ws.getRange("A1").values = [["TECHNOLOGY — COMPARABLE COMPANY ANALYSIS"]];
const hdr = ws.getRange("A1:H1");
hdr.merge();
hdr.format.fill.color = "#1F4E79";
hdr.format.font.color = "#FFFFFF";
hdr.format.font.bold = true;
```

Here the text goes into `A1` before `A1:H1` is merged and styled.